**`plain`, `hotkey` and `dimColor` on a Claude Code mod's `Button`**

`plain`, `hotkey` and `dimColor` are props of `Button`, the element of a Claude Code mod's interface that runs an `onPress` callback. A button with `plain: true` and `hotkey: 'n'` shows `n: Next` without brackets, with the `n` in color. A button with `dimColor: true` keeps its brackets and draws in gray. In this JavaScript, `noop` stands in for the mod's callback:

```javascript
const noop = () => {}

Button({ key: 'next', label: 'Next', hotkey: 'n', plain: true, onPress: noop })
Button({ key: 'skip', label: 'Skip', dimColor: true, onPress: noop })
```